**Per-message effort preserves prompt cache hits**

Per-message effort, in beta, lets a Claude Fable 5.2 conversation change its effort level (how deeply the model thinks) partway through. The change is delivered as a `role: "system"` message, and prompt cache hits are kept. Code that currently alters `output_config.effort` from one request to the next should move to this mechanism. Availability varies by platform, so verify support on yours before relying on it.